**Decision guide: continuing, branching or stopping a conversation in the Claude Agent SDK for TypeScript**

Several early releases of the Claude Agent SDK for TypeScript added features for the life cycle of a conversation. The right one depends on what should happen to the conversation next.

*Two approaches need comparing from a shared beginning.* The `forkSession` option, introduced in version 0.1.0, fits this case. A session resumed with it becomes a branch, so one starting point can lead to several lines of work. A developer who has let an agent study a bug, for example, can fork once per candidate fix.

*The application is a multi-turn conversation and simpler code is the goal.* Version 0.1.54 added v2 session APIs for that purpose: `unstable_v2_createSession`, `unstable_v2_resumeSession` and `unstable_v2_prompt`. They were released as experimental, and each name starts with `unstable_`. One part changed afterward: in version 0.1.72 the V2 session method `receive()` became `stream()`, for consistency with Anthropic SDK patterns. Code written against an earlier release needed that rename when upgrading.

*A running query has to end now.* Version 0.2.15 added a `close()` method to the Query interface for forcefully terminating running queries.

*The application wants to hook into notifications.* Notification hook support came in that same release, 0.2.15.

| Need | Feature | Version |
|---|---|---|
| Branch a resumed session | `forkSession` option | 0.1.0 |
| Simpler multi-turn code (experimental) | `unstable_v2_createSession`, `unstable_v2_resumeSession`, `unstable_v2_prompt` | 0.1.54 |
| V2 method renamed | `receive()` to `stream()` | 0.1.72 |
| Force a query to stop | `close()` on Query | 0.2.15 |
| Hook into notifications | notification hook support | 0.2.15 |